Inheriting a Claude-powered event-planning agent, an engineer opens the system prompt and winces at stale rules and leftover rituals. The monthly API spend is high, and he drafts a note to his manager that blames the prompt.

His note claims more than he knows. In a cost-reduction search for a Claude app, a prompt audit and a cost measurement answer separate questions. The audit says what is wrong with a prompt, and only measurement says what those flaws cost. In one measured case, a dated opener full of turn-inflating ritual audited as an obvious cost win, and the cleaned version saved nothing. Before sending the note, he should freeze the model, name in advance the cost bar that a cleaned prompt must come in under, and run the cleaned prompt on his eval to see whether it does.